An editor building a lookup tool over magazine essays dislikes seeing retrieved pieces that stop halfway through a word. She wants every piece to contain whole sentences. For her RAG (Retrieval Augmented Generation) pipeline, the Claude Academy course "Claude with Amazon Bedrock" offers sentence-based chunking in Python:

```python
import re

def chunk_by_sentence(text, max_sentences_per_chunk=5, overlap_sentences=1):
    sentences = re.split(r"(?<=[.!?])\s+", text)
    chunks = []
    start_idx = 0

    while start_idx < len(sentences):
        end_idx = min(start_idx + max_sentences_per_chunk, len(sentences))
        current_chunk = sentences[start_idx:end_idx]
        chunks.append(" ".join(current_chunk))

        start_idx += max_sentences_per_chunk - overlap_sentences

        if start_idx < 0:
            start_idx = 0

    return chunks
```

The regular expression splits at whitespace that follows a period, exclamation mark or question mark. With the defaults, each chunk joins up to five sentences and `start_idx` advances by four, so neighboring chunks share one sentence. The method can struggle with code or technical documents that use periods in unexpected ways.